Some tasks sent to the Claude API involve analyzing data. Others need a file to be generated, or a solution to be improved over several iterations. All three purposes point to one Claude Platform feature, the code execution tool, which gives Claude a sandboxed container for Python and Bash. A related workload that is common in batch processing with server tools, the tools Anthropic runs, is running analysis code over many files.